**Need a number per root cause for our preserved-thinking breaks. Formula?**

For each cause, select the conversations whose first-break diagnosis carried that pattern, then sum their `distinct_dropped_blocks`. The first-break diagnosis is the cause reported where a conversation first loses its thinking blocks, which happens on Claude API models such as Claude Fable 5.2 when history sent earlier has been edited.

Both inputs appear in the per-conversation summary of the replay probe, the tool in the preserved-thinking migration workflow that replays a slice of conversations against the API. As an illustration, if a re-rendered system prompt is the first-break pattern in three conversations with 12, 9 and 4 distinct dropped blocks, that cause scores 25. Higher totals mean more turns of reasoning lost, so they get fixed first.